**Q: Results for Zendesk customers running the Claude-powered custom agents?**

Anthropic's Zendesk case study reports two figures for customers running custom agents, the AI agents that Zendesk customers create for business-specific service work. Automated resolution rose by up to 10%, and human handle times fell by up to 80%. Both numbers are upper bounds: the case study says "up to" for each, and elsewhere it describes automated resolution as having gone up "by as much as 10%" across these customers. They show the largest gains reported and should not be read as the result for every Zendesk customer.